**Which method do I call? Questions and answers on the Zoom Video SDK UI Toolkit API**

These answers follow the ui-toolkit skill of the partner-built Zoom plugin in Anthropic's knowledge-work-plugins repository, which groups the methods of Zoom's prebuilt web video UI by purpose.

*How is a single panel put on screen?* Use a component method. The chat panel comes from `showChatComponent()`, the participants list from `showUsersComponent()`, the settings panel from `showSettingsComponent()` and the control bar from `showControlsComponent()`. `hideAllComponents()` hides every component.

*How does an app find out who is in the session?* `getAllUser()` gets all participants and `getCurrentUserInfo()` gets the current user. Session details come from `getSessionInfo()`, version info from `version()`, and the underlying Video SDK client from `getClient()`.

*What changes the way video is displayed?* `changeViewType()` switches the view mode and `mirrorVideo()` mirrors the self video. For a check of device support there is `isSupportCustomLayout()`.

*How can code react when something happens?* Four named listeners are `onSessionJoined()` for a successful join, `onSessionClosed()` for the end of the session, `onSessionDestroyed()` for the destruction of the UI Toolkit, and `onViewTypeChange()` for a changed view mode. Video SDK events are subscribed to with `on()`, and `off()` unsubscribes from events.

*Is connection quality measurable?* Yes, through three statistics methods. Audio quality stats come from `subscribeAudioStatisticData()`, video quality stats from `subscribeVideoStatisticData()`, and share quality stats from `subscribeShareStatisticData()`.